**Assignment required on M365 MCP Server for Claude**

**M365 MCP Server for Claude** is the name under which Microsoft Entra lists Anthropic's connector app for the remote Microsoft 365 connector used by Claude Desktop on 3P. When this app requires assignment, Entra accepts only administrator consent for its permissions. That holds even in a tenant whose user consent settings would normally let people consent for themselves. The setting also restricts tokens: a user who isn't assigned to the app can't get a token for it. An administrator should therefore assign the connector's users first and switch the setting on afterward.